`--disallowedTools` became a supported option in Claude Code 0.2.82. The other change in that version of Anthropic's agentic coding tool for the terminal was a renaming of tools, done for consistency. The changelog gives two examples, LSTool becoming LS and View becoming Read, and ends the list with "etc."